# How to deploy the KYC Screener managed agent

KYC Screener (`kyc-screener`) is an agent for onboarding checks in Anthropic's `anthropics/financial-services` GitHub repository. These steps deploy it as a Claude Managed Agent.

**1. Go to the template's directory.** It is `managed-agent-cookbooks/kyc-screener`, the Managed Agent cookbook for `POST /v1/agents`. The template has the same source as the `kyc-screener` Cowork plugin. In this repository each cookbook directory is a deploy manifest that references the system prompt and skills of the matching plugin.

**2. Export two environment variables.** The deployment uses `ANTHROPIC_API_KEY` and `SCREENING_MCP_URL`.

**3. Run the deploy script with the agent's slug.** The path is relative to the template's directory, two levels below the repository root.

```bash
export ANTHROPIC_API_KEY=sk-ant-...
export SCREENING_MCP_URL=...
../../scripts/deploy-managed-agent.sh kyc-screener
```

Replace both placeholder values with your own. The script uploads the skills, creates the leaf workers, and sends the resolved config to `POST /v1/agents`.

**4. Look up the steering events.** The template ships with a `steering-examples.json` file that holds examples.

**5. Know where the output file comes from.** The tier named `escalator` is the template's Write-holder. It has the `Read`, `Write` and `Edit` tools, it has no connectors, and it does not touch the onboarding documents, which the template treats as untrusted. The spreadsheet it produces follows this pattern, where `<packet>` is a placeholder:

```
./out/escalation-<packet>.xlsx
```